**Q: Our complaint pleads breach of contract, but honestly the facts look like fraud too. Will `/claim-chart` add a fraud count? And what does it do with defenses?**

It is instructed not to add one. The civil-mode guardrails of the `/claim-chart` skill in Anthropic's claude-for-legal Litigation Counsel plugin say "Chart what's actually pleaded." Claude should not add a count that the complaint doesn't allege merely because the facts might support it, since the skill regards that as a different analysis.

For affirmative defenses, the guardrail concerns burden. When mapping them, Claude is to note whether the burden rests on the defendant, which the skill says is the case for most, or whether raising the defense shifts a burden to the plaintiff.